Six fields make up `settings` on channel and workspace objects in the Claude Tag API, the Claude Enterprise-only beta for Claude in Slack: `enabled`, `instructions`, `model`, `environment_id`, `guest_policy`, and `reply_mode`. On a channel, `settings` reports what that channel itself stores and leaves out anything inherited from the workspace or the organization's Slack defaults. The companion object `sources` names the level that each stored value comes from.